**Is web access in Claude Managed Agents one master switch on the agent, or something finer?**

It is finer than that. Web access is decided tool by tool: `web_fetch` and `web_search` each carry their own `enabled` setting. Set `enabled` to true only when the job, as described, requires the web. A general-purpose or open-ended job keeps both off, and you should tell the user how to switch them on. Anthropic's Go SDK examples for Managed Agents follow that rule and disable both tools in the toolset's `Configs` slice:

```go
Configs: []anthropic.BetaManagedAgentsAgentToolConfigParamsUnion{
    {OfWebFetch: &anthropic.BetaManagedAgentsWebFetchToolConfigParams{Enabled: anthropic.Bool(false)}},
    {OfWebSearch: &anthropic.BetaManagedAgentsWebSearchToolConfigParams{Enabled: anthropic.Bool(false)}},
},
```

For a job that does need one of them, change that entry to `anthropic.Bool(true)`.